A facilities coordinator asks Claude to find the floor plan for the third floor. The file is listed in the search results, but when Claude tries to open it, the attempt ends with a "mime type '...' is not allowed" error. This is how Claude's Microsoft 365 connector treats an unsupported format. Such files still appear in SharePoint and OneDrive search results because they are ordinary files in the libraries, yet Claude can't read their contents. The readable formats are Word, Excel, and PowerPoint (including .doc, .xls, and .ppt), PDF, and plain-text files with the extensions .txt, .md, .csv, .tsv, .json, .xml, .html, .htm, and .log. His drawing is in none of these formats, so the error is expected. Appearing in search results doesn't mean that Claude can open a file.